**I thought Anthropic's MCP helpers could only turn a resource into inline message content. What if I'd rather upload it as a file?**

A second helper covers that. The Anthropic SDK's client-side MCP helpers include one that converts a Model Context Protocol (MCP) resource to a file object for upload. In Python, import `mcp_resource_to_file` from `anthropic.lib.tools.mcp` and call `mcp_resource_to_file(resource)`. TypeScript has `mcpResourceToFile(resource)`, C# has `BetaMcp.ResourceToFile(resource)`, and Go has `mcp.ResourceToFile(resource)`. Java uses `BetaMcp.mcpResourceFiles(resource)`, PHP uses `BetaMcp::resourceToFile($resource)`, and Ruby uses `Anthropic::Mcp.resource_to_files(resource)`. When you do want a content block for a message, the Python helper is `mcp_resource_to_content(resource)`.